Devon has just started taking paid wedding photography jobs and has no accounting software yet. He assumes that any tool for doing bookkeeping through a chat assistant expects an account that has already been set up somewhere else.

The Claude marketplace listing for the Intuit QuickBooks plugin addresses people in his position directly. It asks, "New to QuickBooks?" and answers, "Create your company right in Claude and connect your bank to get started." By the listing's account, a newcomer has two opening steps. First, Devon creates the company for his photography business inside Claude. Second, he connects his bank. From there the plugin is meant for doing QuickBooks Online bookkeeping in Claude, so he would not need an existing QuickBooks company before he begins.